There is no way to run Claude Opus 5.6, Claude Sonnet 5.6 or Claude Opus 5.5 with thinking turned off. A C# request through the Anthropic SDK that leaves the `Thinking` property unset behaves the same as one that passes `ThinkingConfigAdaptive`. Two settings fail on these models with a 400: a thinking budget, written `new ThinkingConfigEnabled { BudgetTokens = N }`, and `ThinkingConfigDisabled`, which is refused at every effort level.